At a hotel chain, one developer uploads each new version of the staff's Claude add-ons by hand and tracks who may use them in a shared spreadsheet. The goal is to ship updates from the existing build pipeline instead.

The Plugins API is made for this. Claude Enterprise organizations use it to inventory their plugins, publish new versions from their own pipelines, and control who can use each plugin. On December 14, 2026, it left beta and stopped requiring the `ce-plugins-2026-09-01` beta header.

A pipeline request sent without that header must include a valid `anthropic-version` header. Dropping the beta header also changes one response detail: `content_scan.reason` values use underscores in place of hyphens, such as `credential_exposure` for `credential-exposure`.